**We're moving a small lookup bot from the Messages API to Claude Managed Agents. It ran with thinking disabled. How do I carry that setting over?**

That setting has no counterpart in Managed Agents. Thinking, the reasoning Claude does before it answers, is always on there. Managed Agents sets the thinking configuration itself, and the agent definition has no `thinking` field, so `thinking: {"type": "disabled"}` has nowhere to go. That value belongs to the Messages API, and only to models that accept it.

What you can control is effort, which governs how readily and how deeply Claude thinks. Set it on the agent's model. For a lookup bot with routine requests, lower it to cut cost and wait time. Raise it if the answers turn out shallow.